A team whose Claude Fable 5 bill is too high, but whose quality is fine, can look first at how much effort each request uses. Anthropic measured a setting that cost roughly 70% to 87% of what the default effort cost, with accuracy unchanged on WideSearch, DeepWideSearch, BrowseComp and GDPval alike. That setting was `medium` effort on Claude Platform. The finding covers that model on those four benchmarks, so other workloads need a test of their own.